Treating the first idle as completion is a mistake for sessions in Claude Managed Agents (beta) whose agent starts workflow runs, the background executions of multi-agent programs that the agent writes. Completion needs two observations in order. Begin by confirming that no run you saw created is still missing its final event, `workflow_run.status_ended`. Then wait for the session to go idle afterward: a `session.status_idle` whose `stop_reason` is `end_turn`. Discard that idle if something you sent, an interrupt for example, brought it about.